**First object landed in the bucket: go live?**

**Q:** A new object just showed up in our Cloud Storage bucket after my Enterprise Frontier Safeguards (EFS) tests. Can I flip production traffic on immediately?

**A:** Check the path, then wait. When your platform holds the bucket, the EFS setup on Claude Platform works once new objects appear under `slab/` or `safeguards-data/slab/`. That signal is the same for Amazon S3 and Cloud Storage. After the first new object, wait 10 minutes before you send real traffic. If nothing ever appears under those prefixes, work through the checks for your bucket type. This test isn't the one to use when another workspace already sends data to your bucket or when the customer holds their own bucket.